**Q: So the Brand Voice plugin's sample cold email goes deep on product features to impress the buyer, right?**

It does the opposite. In before-after-examples.md, from Tribe AI's Brand Voice plugin for Claude Cowork, the rewritten cold outreach email for a fictional B2B SaaS company is rated LOW on technical depth: it talks about outcomes and impact rather than describing features. The other two tone settings are energy, rated HIGH for active language, short sentences and urgency, and formality, rated MEDIUM, meaning professional but conversational. Some trade vocabulary does appear. The email uses "buying signals" and "pipeline", terms that the annotations describe as industry-specific but accessible to a VP of Sales.